Owen coaches a youth rowing club and is getting a regatta entry form completed. The PDF has small printed squares to tick but nothing clickable, and he asks whether Claude has to calculate where each mark lands.

No calculation is needed when the squares were detected. The pdf skill in the anthropics/skills repository explains in FORMS.md that `extract_form_structure.py` records small square rectangles as checkboxes in `form_structure.json`. In Approach A, the method that uses these extracted PDF coordinates, Claude takes the checkbox rectangle directly from that file and uses it as the entry box, the area where the mark goes:

```
entry_bounding_box = [checkbox.x0, checkbox.top, checkbox.x1, checkbox.bottom]
```

This differs from text fields, whose entry boxes are computed from neighboring labels and row lines. It applies to the squares on Owen's form; circular checkboxes are not detected as checkboxes.